An IT coordinator at a small architecture firm is writing a one-page guide to Claude Desktop for staff. Half the office uses Macs and half uses Windows PCs. A designer on a Mac has shown everyone how she taps a key twice and asks Claude something without leaving her drawing program, and the Windows users want the same trick in the guide.

What she demonstrated is quick entry, a Claude Desktop feature for starting chats, capturing screenshots, sharing application windows and dictating from anywhere on the computer. It is currently available only on macOS. Windows users can still use Claude Desktop, but without the quick entry features. The coordinator should therefore label the quick entry instructions as Mac-only (macOS 12 or later, and macOS 14 or later for voice dictation) and leave those shortcuts out of the Windows part.